**A container left on the thread by an interrupted call**

A call that started a container leaves it on the thread when its automatic resume fails or you exit the resume's stream. This is the behavior of beta message threads in the Anthropic TypeScript SDK, where the next attempt restarts the call. Change the value first. The replacement for `container` is `null`, or only `{ skills: [...] }` when skills are attached, and the method that applies it is `thread.update()`. The step is for a container that the interrupted call started.